**The `github` owner wildcard in Claude Code's allowlist**

An owner wildcard is a `strictKnownMarketplaces` entry that admits every plugin marketplace repository under one GitHub owner. It requires Claude Code v2.1.223 or later.

```json
{
  "strictKnownMarketplaces": [
    { "source": "github", "repo": "your-org/*" }
  ]
}
```

On this managed allowlist the wildcard is case-sensitive. It follows the exact-match rules for `ref`, so the ref must match or be missing on both sides, and it accepts any `path` in the repository unless the entry pins one. The `*` has to replace the entire repository name. Claude Code treats `*/plugins` and `your-org/tools-*` as invalid, ignores them, and matches nothing with them.